`BetaManagedAgentsMemoryVersionOperation` is a type in Anthropic's beta API for memory stores. It states the kind of change that a memory version records, where a memory version is the record of one change to a memory. The type has three possible values:

```
BetaManagedAgentsMemoryVersionOperation = "created" or "modified" or "deleted"
```